**Tier 3 (Kubernetes) for hosting a Claude Agent SDK agent**

Tier 3, Kubernetes, follows Docker and Modal in the Claude Cookbook notebook "Hosting your agent", which deploys a Python Claude Agent SDK agent. It provides pod-per-session isolation, an authenticating gateway with tenant-scoped sessions, egress lockdown that restricts outbound traffic, and a warm standby pool of pods that spares new sessions a cold start. In exchange, you operate the cluster, the gateway and Redis. Choose it for multi-tenant production, for regulated environments, or when you already run Kubernetes and want agents under the same operational model as everything else.